Kwame had written several Claude Code hooks that approve or deny actions, so he wrote his working-copy script in the same style. It made the checkout, returned a friendly `systemMessage`, and printed no location. The session never got its isolated directory and showed an error.

WorktreeCreate hooks, which run when Claude Code creates a worktree, follow different rules from the standard allow/block model. The outcome depends on whether the hook succeeds and on the path it hands back. The hook must return the path to the directory it created, and Claude Code adopts that path as the isolated session's working directory. A hook that fails, or that yields no path, makes worktree creation fail with an error.

Kwame's message was lost too, because Claude Code discards `systemMessage` and `continue` for this event. His script needs to end by returning the directory path.